Before a colleague installs a writing add-on, Tomasz, who handles IT for an architecture practice, wants to know whether it makes network calls or reports usage. The add-on is LinkedIn Posts Skills - Automations.app, a plugin on the Claude marketplace with 12 skills for LinkedIn organic posts. Its listing describes it as "Instruction-only, no built-in network client or telemetry." The plugin thus supplies instructions and, by that account, has no component of its own for sending data out.

Two cautions follow in the same listing. The user's AI host, the application in which the skills run, may process inputs remotely. Optional authorized tools may also send queries or report parameters to providers. For Tomasz, the instruction-only claim covers the plugin itself, while the host and any authorized tools remain possible routes for data to leave.